Two colleagues at a surveying firm disagree about how their MCP server should talk to clients. Dmitri runs it on his laptop as a subprocess while developing. Ayesha wants several field offices to reach it over the network.

Both cases are covered by the Node/TypeScript guide in the mcp-builder skill of Anthropic's anthropics/skills repository. According to that guide, which is for projects already on v1 of the TypeScript SDK, the SDK supports two main transports, meaning the mechanisms that connect server and client. Streamable HTTP is recommended for remote servers: web services, remote access and multiple clients. The other, stdio, is for local integrations: command-line tools, local development and subprocess integration.

Dmitri's setup calls for `StdioServerTransport`, and Ayesha's calls for `StreamableHTTPServerTransport`. The guide's complete example supports both, choosing HTTP when the `TRANSPORT` environment variable is `http` and defaulting to stdio.